`group` states the period of a spend limit in an LLM gateway's response to Claude Desktop's `GET /api/oauth/usage` request. Its values are `daily`, `weekly` and `monthly`. Claude Desktop shows one spend limit, the one whose entry in the `limits` list has `"is_active": true`. This entry describes an active monthly spend limit:

```json
{
  "kind": "spend",
  "group": "monthly",
  "percent": 54,
  "resets_at": "2027-02-01T00:00:00Z",
  "is_active": true
}
```